Every container in a music-streaming company's cluster already receives a signed token from the company's own OIDC identity provider. The infrastructure lead asks whether the playlist-description workers could prove who they are to Claude with those tokens, and whether the setup can be scripted.

Workload Identity Federation (WIF) on Claude Platform covers this, and the Admin API manages its two linking pieces for a Claude Console organization:

1. A **federation issuer** (ID `fdis_...`) registers an OIDC identity provider whose tokens may assert workload identity for the organization.
2. A **federation rule** (ID `fdrl_...`) maps that issuer's tokens to service accounts and scopes. Service accounts (`svac_...`) are the non-human identities that WIF tokens act as.

The setup script must authenticate with an `org:admin` access token, because the issuer and rule endpoints accept no other credential. A user needs the admin role to obtain that token.